The Alpha Vantage MCP Server can retrieve company-level data for use in Claude: fundamentals, financial statements, the P/E ratio (price to earnings), EPS (earnings per share), market cap and dividend yield. Among the tools named in its Claude marketplace listing are `COMPANY_OVERVIEW`, `BALANCE_SHEET` and `CASH_FLOW`.